One person working with one AI agent on individual tasks is what Anthropic calls a "single-player" experience. Anthropic says work with AI is moving away from that arrangement toward a "multiplayer" one, where a team made up of humans and agents pursues shared goals together. This shift is the subject of a Perspectives article dated June 24, 2026 and tied to the Claude Tag product, titled "Building effective human-agent teams."